**`title` on a Claude document block and its length limit**

`title` is an optional field on a Claude API `document` block, and its length is limited. Longer descriptive details belong in `context`, a second optional field that can hold document metadata as text or as stringified JSON.

```json
{
  "type": "document",
  "source": {"type": "text", "media_type": "text/plain", "data": "Sales rose in the north region."},
  "title": "Quarterly report",
  "context": "{\"department\": \"sales\", \"revision\": 3}",
  "citations": {"enabled": true}
}
```

Both fields are passed to the model, but the citations feature cites from neither of them.